A voice-driven cooking coach trades short remarks with the cook every few seconds: "what's next," "how hot," "for how long." Each tiny question is uploaded along with the entire chat so far, and the developer wishes the server could remember it.

Message threads, a beta feature of the Claude API, do that. The Messages API is stateless by default, but with a thread the API can keep the conversation so that each later request sends only the new messages.

A thread is best-effort and short-lived, which matters when a dish simmers unattended. Plan for a thread to expire 5 minutes after the last response that the API stored. The API deletes every thread no more than 1 hour after its last use. Threads suit the rapid exchanges, but the app keeps its own copy of the conversation for when the cook returns after a pause.